**I noticed that the Linear integration for Claude Managed Agents got pulled out of Anthropic's claude-cookbooks repo and put in claude-quickstarts. I'm guessing that's because it's a full app and not a notebook. Is that right?**

Yes, that is the reason the claude-cookbooks README gives. The Linear × Claude Managed Agents example "is a runnable app rather than a notebook," and runnable apps belong in anthropics/claude-quickstarts. The anthropics/claude-cookbooks repository keeps the notebook demos. Managed Agents notebooks such as `data_analyst_agent.ipynb` and `slack_data_bot.ipynb` are in claude-cookbooks, while the Linear app sits in claude-quickstarts at `managed-agents/linear`.